A florist network's admin tool has three trash buttons on its spec: one for a photo someone attached in a claude.ai conversation, one for a price-list PDF uploaded to a project, and one for a plain-text style guide in that project. The developer wonders whether that means three different calls.

Two Compliance API endpoints cover all three buttons. Delete file handles both chat files and project files, so it serves the photo and the PDF. Delete project document removes a single project document by its ID, which fits the style guide, listed with `type` `project_doc`.

Both deletes are permanent and need the `delete:compliance_user_data` scope on a Claude Enterprise Compliance Access Key. Delete file can leave copies behind: it does not remove a copy in a chat's session in the cloud, or the copy that a chat with code execution on keeps for running code.